On Monday morning, an on-call engineer named Farah finds that no new Anthropic traces have reached her dashboards. She runs Terraform again, expecting it to switch the export back on, and nothing changes.

Anthropic's Terraform provider reports this condition but doesn't alter it. The `state` attribute of the `anthropic_telemetry_destination` data source says whether an OpenTelemetry destination receives deliveries, through a nested `enabled` or `disabled` attribute. Terraform does not change `state`.

```hcl
output "export_state" {
  value = data.anthropic_telemetry_destination.main.state
}
```

If the output shows that the destination is disabled and the API disabled it, Farah enables it again through the Console or the API. The nested `state.disabled.reason` tells her whether a caller or the API disabled it and, when the API did, why.